**I assumed every Claude model gets the task list tools out of the box. After upgrading the TypeScript Agent SDK and changing models, my agent no longer has them. Is this a bug?**

No, availability depends on the model. The five task-tracking tools, `TodoWrite`, `TaskCreate`, `TaskGet`, `TaskUpdate` and `TaskList`, are on by default only for Claude Opus 4.7, Claude Sonnet 4.6, Claude Haiku 4.5 and earlier models. Any other model lacks them until you opt in, and that includes a model ID that Claude Code doesn't recognize.

This default set applies in Claude Code v2.1.268 and later. The TypeScript Agent SDK bundles that Claude Code version starting with SDK v0.3.268, so an upgrade to that release or a later one, combined with a model outside the list, would explain what you see.